An office manager is planning a trip for a site visit that needs a plane ticket, a room and a vehicle to reach a factory outside the city. She wants to check that one tool covers all three before adding it to Claude. The tool list of Otto Travel, a business travel plugin in the Claude marketplace, has entries for each. For flights there are three tools: `search_flights`, `query_flights` and `book_flight`. Hotels also have three: `search_hotels`, `get_hotel_rooms` and `book_hotel`. Rental cars have two: `search_cars` and `book_car`. Each category therefore has both a search tool and a booking tool. For the car, the listing offers this example request: "Otto, get me a midsize rental car at O'Hare Tuesday through Thursday".